**Q: We generate a slightly different JSON schema per customer request. Any performance cost to that versus one fixed schema?**

There is. With Claude API structured outputs, each new schema incurs a one-time compilation cost, so its first request is slower. Later requests with the same schema use a 24-hour cache. A schema that is new on every call pays the compilation cost every time, while a fixed one can benefit from the cache.

Claude Opus 5.6 and Claude Sonnet 5.6 are an exception to the compile-once pattern: they can compile the same JSON output schema again on a later request, so even a fixed schema may not stay fast. Compiling often can also return a 429 or 529, and your code should be prepared to handle both statuses on these models.